An administrator at an architecture firm, Rosalind, is reorganizing the company's shared instruction sets and wants none of them flowing into anyone's Claude Code until the cleanup is done. Visiting each employee's machine isn't practical.

An organization can stop skill syncing for everyone by turning off the **Plugins and skills** setting on claude.ai. Skill sync is how Claude Code downloads the skills enabled for a claude.ai account. Once the setting is off, the skills already downloaded stop loading and move to a `.trash/` folder. The files can be recovered there only until Claude Code deletes them, so Rosalind tells staff who want a copy of a downloaded skill to retrieve it from `.trash/` promptly.